Gustavo, a contractor wrapping up a project, removed Claude's key from a repository's secrets and assumed the key itself was now dead. It isn't. Deleting a GitHub secret leaves the credential it held valid.

Uninstalling the Claude Code GitHub Action, which runs Claude Code in GitHub workflows, includes deleting its authentication secret. That is `ANTHROPIC_API_KEY` for a Claude API key or `CLAUDE_CODE_OAUTH_TOKEN` for a subscription token. Gustavo deletes it from the repository, and if it had been shared across repositories he would delete it from the organization-level Actions secrets as well.

Either secret can vanish from GitHub while the credential keeps working. Since Gustavo used an API key and wants it retired entirely, he takes one more step: he opens the Claude Console at platform.claude.com and deletes the key there too.